A gym owner spends Monday mornings switching between a chat with Claude, where she plans the week, and a separate analytics tool, where she checks her numbers and adjusts charts. She wants to ask about her figures and reshape her reports in the same place where she is already talking through decisions.

If her business data lives in CorralData, the Claude marketplace has a connector for this. Its listing says that connecting Claude to CorralData lets Claude query her data, build dashboards, and manage boards and data apps without leaving the conversation. To set it up, she opens the CorralData page at claude.com/marketplace/plugins/corraldata and chooses "Add to Claude." After that, a question about her data or a request for a new dashboard can go into the chat itself.